**Questions and answers on the `computer` toolset's mouse types in the Claude Messages API**

*Which types describe pressing and releasing the left mouse button?*
Two tools in the `computer` toolset split that work. `ComputerLeftMouseDownInput` is the input of `left_mouse_down`, described as "Press and hold the left mouse button at the current cursor position." `ComputerLeftMouseUpInput` is the input of `left_mouse_up`, described as "Release the left mouse button."

*Where does a middle click land?*
The `middle_click` tool takes a `ComputerMiddleClickInput`. Given an (x, y) pixel coordinate, it clicks the middle button there. With `coordinate` left out, it clicks at the cursor's current position.

*How is a position written for `mouse_move`?*
`ComputerMouseMoveInput` has a `coordinate` field, an array of numbers whose minimum and maximum length are both 2. The first number is x, the distance in pixels from the left edge. The second is y, the distance in pixels from the top edge. This input points 40 pixels from the left and 900 pixels from the top:

```json
{ "coordinate": [40, 900] }
```

*What are the types whose names end in `Config`?*
Each is an object holding the config overrides for a single tool. They pair up as follows:

- `left_mouse_down` has `ComputerLeftMouseDownConfig`.
- `left_mouse_up` has `ComputerLeftMouseUpConfig`.
- `middle_click` has `ComputerMiddleClickConfig`.
- `mouse_move` has `ComputerMouseMoveConfig`.
- `right_click` has `ComputerRightClickConfig`.